**What file support do I get on Microsoft Foundry?**

*I'm new to this. My company uses Microsoft Foundry (hosted on Anthropic), and I'd love to stop resending the same document with every request. Later on we might try Managed Agents with those files too. What can I count on?*

Your first goal is covered. On Microsoft Foundry (hosted on Anthropic), the Files API is available with the Messages API on all models: upload the document once, get a `file_id`, and refer to it in a `document` block. Managed Agents is not listed as a supported API for the Files API on that platform. The platforms where the Files API is available with Managed Agents are the Claude API, Claude Platform on AWS and Claude Models on Google Cloud (Anthropic managed).